**Finding out what exits your network and who can get to the server**

An engineer is about to turn on risk detection, Claude's daily review of agent sessions, for a self-hosted Claude Managed Agents server. She learns that session history goes to the inference provider during a check, and she wants the wider picture: which data leaves the network, and who is able to reach the server itself? Both questions have one home on Claude Platform, the guide titled *Data and access in self-hosted Claude Managed Agents*.